**Q: Where does a Claude for Manufacturing report end up once it's made?**

It appears in the conversation, and you decide where it goes from there. The plugin's artifact style guide ties this to Microsoft 365 being read-only by default: since a skill cannot assume it can write a file back into M365, every deliverable is produced in chat and the user places it. The guide describes an artifact, its term for an HTML page a skill builds, as something you open, read, and save or forward. It is never something the plugin filed away on your behalf. The single exception covers the two live dashboards, Operations and the Quality Register.